Kwame's company resells Claude access to small agencies. He keeps a spreadsheet that pairs opaque IDs with agency names and sales regions, and it keeps drifting out of date.

The Claude API's beta user profiles can carry both. A `BetaUserProfile`, created with `POST /v1/user_profiles`, has `name`, the real-world name of the company or individual. When `access_type` is `passthrough`, meaning the profile identifies a company the platform resells Claude access to, `name` is that company's name. It reads `null` until the platform supplies one.

The profile also has `metadata`, arbitrary key-value data limited to 16 pairs, with keys up to 64 characters and values up to 512 characters. Values sent at creation must be non-empty strings. Kwame's request body could be:

```json
{
  "access_type": "passthrough",
  "name": "Example Agency",
  "metadata": {"sales_region": "west"}
}
```